A team leader at a marketing agency is holding off on AI tools until someone can give her settled best practices, and she wonders whether waiting is wise. Samantha Garrett, who heads the internal AI Solutions team at Canva, advises against waiting in Anthropic's customer story about Canva's use of Claude. She said, "Never before have we seen new technologies adopted so quickly and integrated so meaningfully as part of the day-to-day." Her recommendation is to encourage teams to experiment and learn as they go, because the space is changing so quickly. In her words, "Rather than waiting for all the answers, giving people the space to test ideas and adapt helps us grow with the technology—and shape where it goes next, together."